A freelance illustrator finishes three commissions in a week and dreads the paperwork: drafting an invoice for each, pricing a quote for a new client, and finding a client record she made months ago. Her billing lives at BillingMart.com, and she wonders whether Claude can work with it.

The Claude marketplace has a plugin for that service called BillingMart. Its listing describes it as the BillingMart.com MCP Server, with five areas named up front: invoice drafts, estimates, client lookup, expenses and billing reports. The server is the piece that links Claude to her BillingMart workspace. Her three chores match the first three areas directly. To get started, she opens the BillingMart page in the Claude marketplace and selects "Add to Claude".